Personal Finance in Claude, Anthropic's feature for asking about connected bank and card accounts, can build views of a user's money on request. A user can ask for a weekly spending chart, a calendar of what's due, or a dashboard of the numbers they choose. Claude builds it, and the user can keep adjusting the result.